`ToolError`, from `anthropic.lib.tools` in the Anthropic Python SDK, differs from a plain Python exception in that it accepts content blocks. A tool's error response to the model can therefore carry images or other structured content along with text.

```py
raise ToolError([
    {"type": "text", "text": f"Failed to load page: {result.error}"},
    {"type": "image", "source": {"type": "base64", "data": result.screenshot, "media_type": "image/png"}},
])
```

In this snippet `result` is the tool's own capture result. There is one exception to the rule: when the `ToolError` comes from a browser toolset or a computer toolset, the SDK sends only its text blocks.